Picture a Model Context Protocol (MCP) tool that answers a call with a resource link, a value that the Claude API doesn't support. If the tool was wrapped by the beta helper `mcpTools()` in the Anthropic TypeScript SDK, the problem is reported to Claude: the tool result is flagged with `is_error: true`, and `UnsupportedMCPValueError` isn't raised. An unsupported MIME type gets the same treatment. The method that sends this error result is `toolRunner()`, which runs tools and passes their results back to the model.